The client-report skill in Anthropic's anthropics/financial-services repository sets two requirements on how performance is presented to clients. Performance must be calculated net of fees unless the client or compliance requires gross. Reports must also always include appropriate disclaimers and disclosures, with past performance and risk factors named as examples of what these cover.